**Am I right that events might reach my server from a new Anthropic organization webhook before I have any way to verify them?**

You are right. With the `anthropic_beta_organization_webhook` resource in the Anthropic Terraform provider, deliveries can begin as soon as the endpoint is created. Terraform does not hold the signing secret, so at that moment your receiver has nothing to check the signed requests against. It stays unable to verify them until you regenerate the secret with `POST /v1/organizations/webhooks/{webhook_endpoint_id}/regenerate_signing_secret`, using the resource's `id`, and store the value that comes back.